**Do organization settings for Claude artifact apps cover personal accounts?**

*I turned off Install as app for our Enterprise org. So nobody can use artifact apps on a company laptop, even signed in to their own Claude account, correct?*

Not quite. The organization settings for artifact apps (beta, on Team and Enterprise plans) apply only while your organization is selected in Claude. They don't reach a personal account on that laptop.

To cover personal accounts on company computers as well, use device policy (MDM) for Claude Desktop. Its keys apply to every account on the computer, and they can only turn features off. You can use both controls together: where organization settings and device policy differ, the stricter one applies.